`run_conversation`, a Python function in Claude Academy's "Claude with Amazon Bedrock" course, passes the tool schemas to the course's `chat` function and then loops. The loop's exit condition depends on the stop reason that comes back with Claude's response. While the stop reason is "tool_use", the function keeps looping. As soon as the stop reason is any value other than "tool_use", the loop ends.